For an A/B trial, the developer of an email-newsletter composer wants to send drafts to Claude by both Google Cloud routes from one worker. The plan budgets for two sets of secrets and assumes the permissions already granted will cover both routes.

That plan has it backwards. Google Cloud credentials, including Application Default Credentials, authenticate to both Claude Models on Google Cloud (Anthropic managed) and Claude Models on Google Cloud (Google managed), so both routes use the same kind of credential. Permission is what comes in two parts, because each offering grants access through its own IAM roles, Google Cloud's way of assigning access.

- Anthropic managed uses `roles/claude.admin`, `roles/claude.user` and `roles/claude.viewer`.
- Google managed uses Agent Platform IAM roles.

Before the trial begins, the developer arranges a grant on each side. Access to one offering says nothing about access to the other.